Taplio's listing on the Claude marketplace gives three example requests for its LinkedIn plugin, each in plain language. The first is "Turn my newsletter into a post and queue it for tomorrow morning." The second is "Find three hooks that are working in my niche and draft each one." The third is "How did my posts do this month, and what should I do next?" Taplio says that the user asks this way and Taplio does the work.